The trace viewer for a recruiting platform shows database queries and internal calls from most services. A new Go worker that writes job descriptions with Claude shows nothing for its model requests, and the team wonders whether it must instrument them by hand.

The Anthropic Go SDK supports OpenTelemetry tracing. It emits a span, the record of a single operation within a trace, for each request that it sends to the API. That behavior has one condition: the application has to register an OpenTelemetry tracer provider. The first thing to check in the new worker is therefore whether it registers a provider at all. Once it does, requests made through methods such as `client.Messages.New()` produce spans from the SDK itself, and the remaining setup is sending those spans to the team's observability platform.